**When Claude Code fails to launch**

If typing `claude` never gets you into a session, there is no prompt at which to enter the in-session `/doctor` command, the automated check of installation, settings, extensions, and context usage. Diagnosis then has to start from the shell. For this situation, run `claude doctor`, written without a slash, directly in your shell instead.